A Claude API response may ask for a click and a screenshot in the same turn, as two separate `tool_use` blocks. Each one names its specific action in `name`, and both are marked with `"toolset_name": "computer"`. Multiple calls issued in one turn like this form a batch action, a frequent pattern with the computer use tool's `computer_toolset_20260801` toolset.

```json
[
  {
    "type": "tool_use",
    "id": "toolu_01WkoTUvSHDzTBu2xnGk8Ep8",
    "name": "left_click",
    "toolset_name": "computer",
    "input": { "coordinate": [512, 742] }
  },
  {
    "type": "tool_use",
    "id": "toolu_017nJn3RgSCkTMwuZDb4uUov",
    "name": "screenshot",
    "toolset_name": "computer",
    "input": {}
  }
]
```